# The security posture object in the Compliance API

The Compliance API, part of the Claude API, reports an organization's security controls through one endpoint:

```http
GET /v1/compliance/organizations/{organization_id}/security_posture
```

The path parameter `organization_id` is the organization's UUID. Controls are evaluated at the time of the request, so the results are current as of that call. The response's `type` is always `security_posture`.

## The list of controls

All controls arrive in a single `controls` array that is never empty and is not paginated. Some controls may have no entry, for instance one that concerns a feature the organization cannot have. An absent control is therefore not a pass.

## What describes a control

The `id` is identical across organizations and never changes, and `display_name` is the control's name in English. Two fields hold display text whose wording can change: `current_value`, the value that was read, and `desired_state`, the recommended value, which is null if none exists for this organization.

`current_value` is null in three cases: on a manual control (one that only a person can check), while the control's `status` is `not_evaluated`, and while it is `not_applicable` because the control applies only when another setting has a certain value.

## Attestations

A control comes with its `attestation` (which records when it was made, who made it and any comment) when the endpoint returns one. The field is null when nobody has attested, when that kind of attestation is not enabled for the organization, and while `status` is `descriptive`, `not_applicable` or `not_evaluated`. A stored attestation of a kind that the endpoint does not return also appears as null, so a null value is no proof that nobody has attested.